**`enabledPlugins`: six sources in precedence order**

`enabledPlugins` is the Claude Code setting that says which plugins should be on. An entry can come from six sources, listed from lowest precedence to highest:

1. `--add-dir`: settings files in a directory passed with that flag
2. `user`: `~/.claude/settings.json`, for you in every project
3. `project`: `.claude/settings.json`, for everyone who clones the repository
4. `local`: `.claude/settings.local.json`, for you in this repository only
5. `flag`: the `--settings` value passed at launch, for this session only
6. `managed`: managed settings